**What happens if I seed a thread with `"content": null`?**

Curious what the Claude API does when a message thread's create request starts with a `compaction` block that has no summary. I use threshold compaction in beta.

*Answer:* The API ignores the block and returns no error, so the new thread holds none of the conversation. This first message carries nothing forward:

```json
{ "role": "assistant", "content": [{ "type": "compaction", "content": null }] }
```

The exception is a request with the `compact-2026-09-04` beta header, which gets a 400 error instead. In both cases the request is a mistake, so check `content` first. When it's `null`, resend the request that reached the trigger, send the full conversation without `thread`, or, if no async tool call is running, write your own summary.